Purchase orders at a restaurant chain are drafted by an agent on Claude Managed Agents, and a manager must sign off on each one. A TypeScript worker runs the ordering tool, while managers approve from a separate tablet app. The developer wonders how to relay a tablet's answer to the worker.

The Managed Agents reference custom tool loop (`@anthropic-ai/sdk` 1.19.0 or later), Anthropic's example client for developer-run tools, reads the answer from the session. It treats the first processed `user.tool_confirmation` event for a call as the decision, whoever sent it. The tablet app's backend can send one, where `event` is the `agent.custom_tool_use` event:

```typescript
await client.beta.sessions.events.send(session.id, {
  events: [
    {
      type: "user.tool_confirmation",
      tool_use_id: event.id,
      result: "allow"
    }
  ]
});
```

An earlier run of the same worker counts too, so an approval processed before a restart remains the decision afterward.